Nadia teaches a coding bootcamp and asks her students to run `claude auth login` before class, so that nobody loses time signing in. One student did exactly that, yet his first `claude` session still opens with a login prompt. His laptop has an older Claude Code install.

The version explains it. Before Claude Code v2.1.290, the login prompt appeared during first-launch setup whether or not the user was already signed in. Updating Claude Code lets an earlier sign-in skip the prompt, so Nadia has him update.

If a student on v2.1.290 or later still sees the prompt, other causes are worth checking: an expired sign-in that can't be refreshed, a `forceLoginOrgUUID` restriction in managed settings, or a `forceLoginMethod` setting that requires a different kind of login.